At an online bookseller, merchandisers already query a private catalog server from claude.ai. The server speaks the Model Context Protocol (MCP) and is reached through an MCP tunnel set up for Claude Enterprise. Now a backend developer is building a nightly repricing agent with Claude Managed Agents and assumes it can reuse that same connection.

It can't rely on that tunnel. An MCP tunnel gives Claude a path to a server in a private network, and using one server in both Claude Platform and Claude Enterprise means getting access and setting up a tunnel for each product.

The Claude Enterprise side is done: access came through the Anthropic account team. The repricing agent belongs to Claude Platform, so the developer requests access to the research preview of MCP tunnels there and sets up a second tunnel for the same catalog server.